A grocery pricing analyst knows that raw-material costs move constantly, yet his team rarely finds time to check whether supplier prices should follow. Rohlik Group faced this before working with Duvo. Anthropic's case study describes Rohlik as Europe's leading online grocer, with more than €1.5 billion in revenue and thousands of commodity-linked SKUs (individual stocked products) across five markets. Its tracking used to happen quarterly at best, and often not at all. Duvo's Claude-based agents now monitor continuously, build negotiation cases, and initiate supplier outreach. The reported result was €1.45M in annualized savings in the first week. It came from continuous price monitoring and automated supplier outreach covering 120+ SKUs and 15+ suppliers.